`tool_configuration` was the object that controlled tools in `mcp-client-2025-04-04`, the deprecated version of the Claude API's MCP connector (a beta feature that links Messages API requests to remote Model Context Protocol servers). It sat inside each `mcp_servers` entry and held a boolean `enabled` and an array `allowed_tools`:

```json
"tool_configuration": {
  "enabled": true,
  "allowed_tools": ["example_tool_1", "example_tool_2"]
}
```

The migration target is `mcp-client-2025-11-20`, which drops this object in favor of an MCPToolset placed in the request's `tools` array.